"Content Examples" is the part of the Brand Voice plugin's guideline template that holds complete sample pieces of content. Brand Voice is a Tribe AI plugin for Claude Cowork, and the template defines the structure of the brand voice guidelines it generates. "Content Examples" has two subheadings. "Excellent Examples" contains full examples annotated with what makes them on-brand. "Examples to Avoid" contains full examples annotated with what is off-brand and how to fix it. The template's usage notes state that "All examples must have source attribution".